**I assumed the Local Falcon plugin was purely about rankings and had nothing for customer reviews. True?**

That assumption is mistaken. Review analysis is one of the capabilities that the Claude marketplace listing gives for the Local Falcon MCP server, which connects Claude to a Local Falcon account. The server analyzes reviews with two kinds of breakdown: by sentiment and by topic. Two tools in the listing relate to this work. `listLocalFalconReviewsAnalysisReports` is the listing tool for reviews analysis reports, and `getLocalFalconReviewsAnalysisReport` is the one for fetching a single report. They sit alongside the plugin's ranking features, such as geo-grid scans.